8 MiB serves two roles in how a self-hosted Claude Managed Agents server handles Model Context Protocol (MCP) tools. First, it is the refusal threshold: a response from an MCP server that is larger gets rejected, leaving the model with an error and no result. Second, it is the storage maximum: the server keeps no more than 8 MiB of a tool result. Operators who want to store less can lower `mcp.max_result_bytes`.